Agents on your own Claude Managed Agents server need workers that you supply, and there are two ways to supply them. You can deploy new workers, or you can take workers that already run self-hosted sandboxes for the hosted service and reconfigure them to point at your server. In both cases the environment they serve is a `self_hosted` environment. Cloud environments aren't an option on a self-hosted server, which answers a request to create one with `400`.